Nadia's agent gathers speaker contact details for a conference website. She marked the address field as an email in her schema and expects malformed addresses to be caught for her.

Structured outputs in the Claude Agent SDK, which validate an agent's JSON against a schema, won't make that check. The `format` keyword, as in `"format": "email"`, is accepted as an annotation and isn't enforced by the SDK's validator. Her Python schema is accepted, but the address pattern goes unchecked:

```python
schema = {
    "type": "object",
    "properties": {
        "speaker": {"type": "string"},
        "contact": {"type": "string", "format": "email"},
    },
    "required": ["speaker"],
}
options = ClaudeAgentOptions(
    output_format={"type": "json_schema", "schema": schema}
)
```

To catch bad addresses, Nadia checks the value in her own code after reading `structured_output` from the result message. Before v2.1.205 the behavior differed: any schema containing `format` was treated as invalid.